**Q: How does my auth server know a user picked Claude sign-in?**

Look for `idp_hint=claude` on the request. Claude sends that parameter to your MCP connector's authorization server when a person chooses to sign in with Claude. On plans and apps that offer the option, the choice appears in a dialog box that asks **How do you want to sign in?**, where **Continue with Claude** is one answer. The other answer, **Use a different login**, opens your usual login page.

Once you see the parameter, you can redirect the person to Claude's approval page or show a page of your own first. Signing in with Claude is in beta, so endpoints and parameters like this one can change.